# Code review: region handling in a Python-to-TypeScript port for Claude on Amazon Bedrock

The original service used Anthropic's Python SDK against Amazon Bedrock's `bedrock-runtime` endpoint and passed no region:

```python
from anthropic import AnthropicBedrock

client = AnthropicBedrock()
```

The port copied that shape into TypeScript:

```typescript
import AnthropicBedrock from "@anthropic-ai/bedrock-sdk";

const client = new AnthropicBedrock({});
```

**Comment 1: credentials carry over.** Both `AnthropicBedrock` clients accept explicit keys or fall back to the default AWS credential providers, such as `~/.aws/credentials` or the `AWS_ACCESS_KEY_ID` and `AWS_SECRET_ACCESS_KEY` variables. Temporary credentials are passed as `aws_session_token` in Python and `awsSessionToken` in TypeScript. No change is needed here.

**Comment 2: the region does not carry over.** Our machines set `us-west-2` only in `~/.aws/config`. Without `aws_region`, Python checks `AWS_REGION` / `AWS_DEFAULT_REGION`, then the region of the boto3 session or AWS profile, which includes that file. It raises `ValueError` when nothing resolves. Without `awsRegion`, TypeScript checks `AWS_REGION` and then falls back to `us-east-1`, never consulting `~/.aws/config` for the region. The port would therefore send traffic to `us-east-1`.

**Requested change.** Set the region in code:

```typescript
import AnthropicBedrock from "@anthropic-ai/bedrock-sdk";

const client = new AnthropicBedrock({ awsRegion: "us-west-2" });

const message = await client.messages.create({
  model: "global.anthropic.claude-opus-4-6-v1",
  max_tokens: 256,
  messages: [{ role: "user", content: "Hello, world" }]
});
console.log(message);
```

To pass keys explicitly instead, add `awsAccessKey`, `awsSecretKey` and, for temporary credentials, `awsSessionToken` to the same constructor object.